**What happens if nobody touches a self-issued tunnel certificate**

Left alone, a server certificate that your team issued for an MCP tunnel in Claude Enterprise reaches its expiry date, and then requests fail. There is no background job to replace it. The way to avoid the outage is to renew the server certificate yourself ahead of that date. The same renewal task is how you add a hostname to the certificate. In both cases a restart is unnecessary, since the proxy picks up the new certificate on its own.